Tasked with picking an AI model for a help desk, a procurement manager is unsure what to measure. She looks for a company that has explained its criteria.

Lyft ran comprehensive tests across multiple AI models before choosing Claude, weighing quantitative performance alongside qualitative factors that affect customer experience. Two things were tested: how accurate the responses were, and whether a model could take on the tone and persona of Lyft's brand. Elyse Hovanesian, Lyft's Product Lead for AI in Support, described the result: "We tested accuracy of the response and the ability of the AI models to have the tone and persona that represented our brand. In both of those cases, we found that Claude models were best for Lyft's needs." The judgment is Hovanesian's and concerns Lyft's own needs, as reported in Anthropic's Lyft case study.